**Oracle input and null input: expected scores**

An oracle, in an eval for a Claude-powered app, is either the set of reference answers or an input that must pass. A null is empty output or a constant answer. Both are pushed through the entire pipeline, meaning the runner that executes cases together with the grader that scores them. Correct wiring gives the oracle a score of about 100% and the null a score of about 0%. Confirm both results before the first paid full run.